When a connector failed to authenticate on a third-party (3P) deployment of Claude Desktop v1.17377.1, released 2026-06-30, the error showed up in two places, inline in chat and in Settings, along with a Reconnect action. Any type of expired credential brought up a prompt to sign in, and a credential refresh left background Code sessions signed in. Together these made up that release's improved expired sign-in handling for third-party inference providers and connectors.